Editing `.env` or `values.yaml` early, to get a head start on a Claude Enterprise MCP tunnel upgrade, breaks the required order. An install's files stay untouched while the new release is unverified. After the cosign check prints `Verified` for all three artifacts (the Helm chart and the two images), their digests are what gets deployed, and a team pulling from a private registry copies the release there. The gate that comes ahead of any edit is release verification.